**I set up `Anthropic::BetaRefusalFallbackMiddleware` on my Ruby client. Is the state object global, per request, or something else?**

It is per conversation. The middleware lets the Anthropic Ruby SDK retry refused Claude requests on a fallback model when the provider lacks server-side fallback support. With it, you create one `Anthropic::BetaFallbackState.new` for each conversation and pass that same object on every `client.beta.messages` call belonging to the conversation:

```ruby
state = Anthropic::BetaFallbackState.new  # one per conversation

response = client.beta.messages.create(
  model: provider_model_id,
  max_tokens: 16000,
  messages: conversation_messages,
  request_options: {fallback_state: state}
)
```

Reuse `state` for the next turn, and build a fresh one when a different conversation begins. Leave `fallbacks` out of these requests.